Banks linked through Claude's Personal Finance, a US beta for Pro, Max and Ultra plans, stay connected after a paid plan ends, yet the Personal Finance page is closed to you by then. You can still unlink them from the web. The path runs from "Customize" in the sidebar ("Plugins" on some accounts) to "Connectors," and you finish by clicking a button that starts with "Unlink" and confirming. That button is inside the entry named "Plaid," after the network that links Claude to banks. If no such entry is listed, use my.plaid.com to disconnect Claude, or contact Support.